A finance director is reviewing a request from the legal department for a new AI tool. Her company already has a commitment with Anthropic, and she would like to know whether the purchase can count against it before she looks for a separate budget line.

If the tool is Harvey, the legal AI platform powered by Claude, it can. Harvey is available through the Claude Marketplace, and its listing says: "If you have an existing Anthropic commitment, you can apply it here." The condition is that the commitment already exists. For the next step, the listing invites buyers to contact the team to find the right path for their organization, and it carries a "Request to buy" option.